Fixing one typo in a cached tool description is enough to lose the stored result. The next request to Claude no longer matches the old entry, so the edited content is handled as entirely new and a fresh entry is written. System prompts and every other kind of cached content follow the same exact-match rule. For developers using prompt caching with Claude on Google Cloud's Vertex AI, this behavior is known as cache invalidation, and it is why stable content is the best choice for caching.